**Preventing inaccurate claims and synthetic reviews in AI marketing**

Clear brand guidelines for AI help a retailer prevent inaccurate product claims and synthetic reviews, and a person should review AI-generated marketing content before it is published. Behind both steps are three obligations: accurate marketing claims, disclosed endorsements and transparent sponsored content. Anthropic's Enterprise AI Transformation Guide for Retail attributes those obligations to FTC requirements and lists them under advertising and marketing standards.